A data engineer at a retailer schedules an evening job that asks for the same day's Claude plugin numbers, and the job fails with an error. She also notices that a figure stored on Monday differs slightly when she fetches that day again on Thursday.

Both symptoms are expected with the Claude API endpoint `GET /v1/organizations/analytics/plugins`, which reports plugin installs and invocations to API keys with the `read:analytics` scope. Data is typically available with a 1-day lag. The lag varies by query, and the error returned for a too-recent date names the latest available day. Published data may also be revised by a few percent over the following days.

She changes the job to request the previous UTC day, and to fall back to the day named in the error when that is still too recent. It also re-fetches recent days to pick up revisions.